Picking colors, changing typography, adjusting visual styles, customizing a design system or creating a new theme are all requests that one skill in the Vaadin Skills plugin is intended for. That skill answers them by producing or modifying Vaadin Aura theme CSS configurations. In the plugin's Claude marketplace listing, it appears under the name `aura-theme`.